Reading English text from a scanned image in a `cloud` environment of Claude Managed Agents (beta) is a job for `tesseract`, the OCR tool installed with English language data. PDF work can use `qpdf` or Poppler's `pdftotext` and `pdftoppm`. Office files are converted by LibreOffice in headless form, and general document conversion is handled by `pandoc`. Typesetting uses TeX Live through `latexmk`, `xelatex`, or `pdflatex`. Images go to ImageMagick's `convert` and `identify`, while audio and video go to `ffmpeg`. None of them needs installing.